A theatre costume rental shop lets production companies place holds through AI agents, and the staff want each hold tied to the agent that placed it. The developer's stopgap asks agents to type their own ID into a notes field.

Signed values already exist for this. A workload authorization grant, the JWT that Anthropic sends for an agent in Claude Managed Agents (in beta, available by request), describes the caller with two Anthropic-set claims. `agent_id` is the ID of the agent that makes the call, such as `agent_011CYm1BLqPXpQRk5khsSXrs`. `sub` is an identifier for the agent, built from `tenant` (the ID at the end of the customer's issuer URL) and `agent_id`.

One exception affects the records: for an inline agent or an outcome evaluation, `agent_id` holds the ID of the session's agent. To identify an agent, the server uses the combination of `iss` and `sub`.